Book-club organizers want an assistant that discusses novels in thoughtful paragraphs, yet members sometimes ask it to rank five candidates for next month. The developer needs a rule that discourages bullets without blocking a requested ranking.

The sample `<avoid_excessive_markdown_and_bullet_points>` prompt for the Claude API includes such a rule. It permits lists in two cases only: the items are truly discrete and a list is the best format, or the user explicitly asks for a list or ranking.

```text
DO NOT use ordered lists (1. ...) or unordered lists (*) unless: a) you're presenting
truly discrete items where a list format is the best option, or b) the user explicitly
requests a list or ranking

Instead of listing items with bullets or numbers, incorporate them naturally into
sentences.
```

The prompt also says "NEVER output a series of overly short bullet points." Depending on the model, this strictness can suppress needed structure. Claude Sonnet 5.6 follows formatting instructions very closely, so remove the list rules there if lists are wanted.